# Decision guide: which MCP Inspector TUI tab answers your question?

First decide on the client. The MCP Inspector's TUI, its terminal interface, matches the web client's interactive exploration of tools, resources and prompts. Choose it over SSH on a remote host, in a locked-down environment, or to avoid leaving the terminal. Then choose a tab by its key.

- **What is this server?** Info (`i`) gives its name, version, instructions and configuration, masking credential headers and URL query tokens, plus the client's advertised roots, which `e` edits. A connected HTTP or SSE server adds its Server Card: the source, the trust of each `extensionsInfo` entry, and all differences from the live connection.
- **What does a resource contain?** Browse and read it in Resources (`r`). Subscriptions (`u`) subscribes and unsubscribes where the server supports resource subscriptions.
- **How does a prompt render?** Prompts (`m`) renders it with arguments.
- **Does a tool work?** Tools (`t`) executes it from form-like inputs.
- **Are the skills intact?** Skills (`k`) verifies digests and frontmatter on servers that declare the skills extension.
- **What happened to a task?** Tasks (`s`) lists tasks, fetches results, cancels tasks and clears finished ones on servers that support Tasks.
- **Are events arriving?** Events (`e`) lists event types, subscribes by poll or push, and shows each subscription's status and occurrence log. The server must offer the Events extension, and its entry needs `protocolEra: "modern"`, because the extension exists only on the 2026-07-28 protocol and later.

The remaining keys are Auth `a`, Protocol `p`, Network `n` and Console `o`. Letters were assigned to avoid collisions: Protocol's `p` moved Prompts to `m`, and the global Connect action's `c` moved Console to `o`.